A product manager, Amara, is reading a one-page briefing and can't decide where a given sentence belongs. Is a market statistic part of the opening summary, or does it go further down? And where does she say why her company should care?

The one-page template of the executive-briefing skill in Anthropic's claude-agent-sdk-demos repository gives each of its first three sections a separate job. The Bottom Line is 2-3 sentences covering what the audience needs to know and what to do about it. Key Findings are bullets, each with a data point where one is available:

```
• [Finding 1 - with data point if available]
```

Implications state what the findings mean for the company or team, under this lead-in:

```
What this means for [Company/Team]:
```

Amara's statistic fits a Key Findings bullet, and its consequence for her company fits under Implications.